# Troubleshooting: Claude Code installed with npm inside WSL

This entry covers Claude Code installed with `npm install -g` inside WSL (Windows Subsystem for Linux). Installs made with the native installer can skip it. On npm 12, which skips Claude Code's postinstall step by default, the npm 12 fix is also needed: switch to the native installer or allow the step.

**Symptom: npm reports a platform mismatch during install.**
Set the OS for npm, then force the install. Leave `sudo` off both commands.

```bash
npm config set os linux
npm install -g @anthropic-ai/claude-code@latest --force
```

**Symptom: `claude` prints `exec: node: not found`.**
WSL is probably picking up the Node.js installed on Windows. Run `which npm` and `which node`. A path that begins with `/mnt/c/` points to a Windows binary, whereas a Linux path begins with `/usr/`. Install Node with your distribution's package manager or with `nvm`.

**Symptom: switching Node versions breaks.**
This can happen when nvm exists on both the WSL and Windows sides: WSL imports the Windows PATH by default, so the Windows nvm wins. Most often, nvm simply isn't loaded in the shell. Running `source ~/.nvm/nvm.sh` loads it for the current session. To load it in every session, add these lines to `~/.bashrc` or `~/.zshrc`:

```bash
export NVM_DIR="$HOME/.nvm"
[ -s "$NVM_DIR/nvm.sh" ] && \. "$NVM_DIR/nvm.sh"
[ -s "$NVM_DIR/bash_completion" ] && \. "$NVM_DIR/bash_completion"
```

**Symptom: nvm is loaded, yet Windows paths still come first.**
Put the Linux Node directory at the front of PATH:

```bash
export PATH="$HOME/.nvm/versions/node/$(node -v)/bin:$PATH"
```

**Two fixes to avoid.** Setting `appendWindowsPath = false` stops the Windows PATH import, but you then lose the ability to call Windows executables from WSL. Removing Node.js from Windows is also a poor choice if you use it for Windows development.